# Comparison: Annotations and Documentation as Descriptions of an MCP Tool

The MCP server best practices reference in the mcp-builder skill (`anthropics/skills`) asks server authors to describe their tools in two ways, through annotations and through documentation.

| | Annotations | Documentation |
|---|---|---|
| Purpose | Help clients understand tool behavior | Clearly cover all tools and capabilities |
| Form | Four boolean values | Includes working examples, at least 3 per major feature |
| Security | Hints, not security guarantees | Documents security considerations, required permissions and access levels |

Two annotations concern changes that a tool makes, and their defaults point in opposite directions:

| Annotation | Default | What it indicates |
|---|---|---|
| `readOnlyHint` | false | The tool does not modify its environment |
| `destructiveHint` | true | The tool may perform destructive updates |

With both values left at their defaults, a tool is not marked read-only and is marked as one that may make destructive updates. The other two annotations in the reference's list are `idempotentHint`, which defaults to false, and `openWorldHint`, which defaults to true.

An annotation carries only true or false, and the reference limits how far a client should rely on it. Clients should not make security-critical decisions based solely on annotations, whichever value `readOnlyHint` or `destructiveHint` holds.

Documentation covers matters that none of the four booleans express. The reference says it should specify the permissions and access levels that are required, set out security considerations, and describe rate limits and performance characteristics.